**Is there a slash command in Anthropic's banking plugin for writing the letter that tells bidders how to submit?**

Yes. The Investment Banking plugin in Anthropic's GitHub repository anthropics/financial-services has a `/process-letter` command, described as "Draft a process letter or bid instructions". The command file itself is short. Its main instruction to Claude reads:

```
Load the `process-letter` skill and draft process correspondence.
```

So running the command has Claude bring in the plugin's skill of the same name and then write the draft. The plugin's README lists that skill under Deal Materials, alongside `cim-builder`, `teaser`, `buyer-list` and `datapack-builder`, and summarizes both the command and the skill as "Bid instructions and process correspondence".